Mei teaches an evening programming class. Her handout tells students how to put Claude Code in the display that doesn't take over the full screen, and a student says the command now goes by another name. Mei wonders whether she must reprint everything.

The student is right about the name. Claude Code 2.1.327 added `classic` as the name for the non-fullscreen renderer, the part that draws the interface in the terminal:

```
/tui classic
```

Her printed copies remain usable, because `/tui default` still works. For students on 2.1.327, either `/tui classic` or `/tui default` refers to the non-fullscreen renderer, and Mei can adopt the newer name at her next revision.